An inside sales rep has just had a list of event attendees checked and the good ones saved. His next worry is follow-up: the best-matching people should get outreach soon, and he would rather not copy their names somewhere by hand.

When Claude saves the approved rows in List Mode, the list-qualifying part of the Common Room plugin's prospect skill, it also offers a next move for the contacts scored Strong, the top of the four fit ratings (Strong, Possible, Poor and Unknown). The offer is to enroll those Strong-fit contacts or to add them to a call list, through contact-actions. The skill frames this as an offer, so the rep chooses whether to take it up, and it covers the Strong-fit contacts specifically.